**The `.env` file in a Docker Compose MCP tunnel deployment**

The `.env` file in the deployment directory holds the image digests for a Claude Enterprise MCP tunnel that runs on Docker Compose. A digest is the `sha256:` identifier published for each image in a release. Those digests are how you find your release on Docker Compose: compare them with the digests listed for each release, and the matching entry is the one you have deployed.